"Claude with Amazon Bedrock" is a course on Claude Academy, the learning site at academy.claude.com. After a course introduction that includes an overview of Claude models, it moves through eight topic modules in this order: working with the API, prompt evaluations, prompt engineering, tool use, Retrieval Augmented Generation (RAG), features of Claude, the Model Context Protocol (MCP), and agents. The features module has lessons on extended thinking, image support, PDF support, citations and prompt caching.